Every morning a marketing coordinator hesitates before opening his assistant. He often doesn't know whether a request will stay a one-line question or grow into a full campaign brief, and he dislikes guessing which tool to start in.

With the unified Claude experience for Claude Enterprise, generally available since October 23, 2026, that guess goes away. Claude chat and Claude Cowork are now one Claude on web, desktop, and mobile, and team members no longer choose between the two before starting. He can ask a quick question or hand over a full project in the same conversation. If his question about a product tagline turns into a request for a whole launch plan, he keeps typing in the thread he already opened.